A log collector reading a Claude apps gateway's stderr with `CLAUDE_GATEWAY_LOG_FORMAT=json` set sees two shapes of JSON line. Lines with `ts` and `evt` are audit events; they look the same as without the setting and contain no level field. The other lines belong to the operational log and state their level in capital letters, where the `warn` level shows up as `WARNING` and not `WARN`. That level lives in the `severity` field. The format needs Claude Code v2.1.319 or later on the gateway server.